The practice profile of the Legal Builder Hub plugin, in Anthropic's claude-for-legal GitHub repository, is a file describing the user's practice:

```
~/.claude/plugins/config/claude-for-legal/legal-builder-hub/CLAUDE.md
```

It is not static. The hub reads it again on every run of `/legal-builder-hub:registry-browser`, which searches watched registries, and `/legal-builder-hub:related-skills-surfacer`, which suggests skills. As a result, adjusting the practice type, industry, or watched registries sharpens future recommendations.